**Legal artifacts in Claude for legal teams**

Legal artifacts are the ready-made, editable templates at the center of Anthropic's "Claude for legal teams" offering. They are built for legal work, with uses that range from scanning regulatory change to reviewing contracts to tracking renewals. A team does not have to use them as delivered: it can ask Claude to tailor an artifact, edit it, and add its own data and plugins so that the template fits the way the team works.